# Decision guide: restricting `/ship` and `/steward` in Claude Code

`/ship` opens a pull request, reviews it, and starts a watch, during which Claude works on checks and feedback from your session. `/steward` skips the review on an open pull request. Four controls limit them, and each does something different.

**Neither command should be available in the organization.** Set both skills to `off` under `skillOverrides` in managed settings. The skill behind `/ship` is named `ship-local`:

```json
{
  "skillOverrides": {
    "ship-local": "off",
    "steward": "off"
  }
}
```

**The same goal, using an environment variable.** Set `CLAUDE_CODE_DISABLE_SHIP` to `1`. The `env` key in managed settings is one place to put it.

**`/ship` should not push.** Add a deny rule such as `Bash(git push *)` to managed settings. `/ship` then leaves its commit and push to the developer. The rule also keeps any watch from starting, so it doesn't suit a team that wants watches. A rule that only asks on `Bash(git push *)` is weaker, because `/ship` can still commit and push without that prompt.

**Claude Code should not call the web API of GitLab, Bitbucket, or Azure DevOps.** List the host's name, leaving off any port, in `sandbox.network.deniedDomains`. `/ship`'s commit and push stop as well, while git commands that Claude Code runs itself still contact the host. Developers may go on seeing a notice that Claude Code is `about to read` the API. With the host denied, no call follows that notice.

| Goal | Control |
| :- | :- |
| Both commands off | `skillOverrides` or `CLAUDE_CODE_DISABLE_SHIP` |
| No pushes by `/ship`, no watch | Deny rule `Bash(git push *)` |
| No web API calls to a host | `sandbox.network.deniedDomains` |